What extra spend buys has to be measured on your own tasks, since a pricier Claude model can tie or trail a cheaper one. Paying 4.3 times Claude Sonnet 5.5's cost for Claude Fable 5.2 brought no measurable score gain in one Anthropic test. Fable 5.2 also landed 1.9 points under Claude Opus 5.5 at 2.9 times its cost, whereas Opus 5.5 gained 2.4 points on Sonnet 5.5 for 1.5 times the cost per task. The test covered the 44 DeepResearch Bench II tasks scored for all models, using the Messages API at default effort.